**One of my Claude Managed Agents sessions is heading down the wrong path and I'd like it gone. Do I go straight to delete? We're on the Anthropic-managed offering on Google Cloud.**

Deleting comes last. On Claude Models on Google Cloud (Anthropic managed), the procedure for a running session has three steps in this order:

1. Send the session a `user.interrupt` event. Don't send a `user.message` event after it.
2. Wait for the session's status to reach `idle`.
3. Archive or delete the session, provided you have no further use for it.

The third step is conditional, so you can leave an idle session in place if you still need it. Revoking the creator's Google Cloud access isn't a shortcut, because access is checked only when the session is created.